Membership in a Claude Console organization that already has access changes the first step for someone who wants to use self-hosted Claude Managed Agents. That person signs in to the Claude Console at https://platform.claude.com and switches to the organization with access. For anyone without such a membership, access to self-hosted Claude Managed Agents has to be requested, and the contact for that request is the Anthropic account team.